To learn who has finished moving from the cloud provider to Claude Enterprise, an IT coordinator at a school district keeps a spreadsheet and emails staff to ask whether their chats showed up. Replies are slow.

Claude Desktop 4.16336.0 and later make this scriptable. The app writes a status file named `history-import-status.json` for each user and updates it as the migration proceeds. Its `schemaVersion` is `1`. A device-management script can read it to tell whether a computer is done.

Two details decide whether the script finds the file. It lives in the `Claude` data folder that Claude Enterprise uses, not in `Claude-3p`; on macOS, for example, that is `~/Library/Application Support/Claude/`. And since the file is per user, a script running as SYSTEM or root has to read each user's own folder.